"Evaluate Predictions" is the last step of scANVI label transfer in the scArches reference of the scvi-tools skill, part of Anthropic's bio-research plugin. It prints the distribution of predicted cell types and the mean prediction confidence, counts cells with confidence below 0.5 as low confidence, and filters the query to high-confidence cells, meaning those with confidence of at least 0.7.

```python
print(adata_query.obs['predicted_cell_type'].value_counts())

print(f"Mean confidence: {adata_query.obs['prediction_confidence'].mean():.3f}")
print(f"Low confidence (<0.5): {(adata_query.obs['prediction_confidence'] < 0.5).sum()}")

high_conf = adata_query[adata_query.obs['prediction_confidence'] >= 0.7].copy()
```